Claude Sheets, the beta spreadsheet built into Claude, is turned on or off for Team and Enterprise organizations by Owners and Primary Owners in Organization settings > Artifacts, under Templates. Artifacts must also be on for the organization. An admin can turn off Sheets in Organization settings > Capabilities as well. The default is on for Team plans and off for Enterprise plans. On Enterprise plans, custom roles can limit Claude Sheets to specific groups once it is on.